**Experienced with caching elsewhere, new to Claude's version. My prompt has layers that go stale at different speeds. Will the top-level `cache_control` field cover each layer?**

It won't, because automatic caching on the Claude API places exactly one breakpoint, on the last cacheable block. A layered prompt has several stability boundaries, meaning points where content that rarely changes gives way to content that changes more often. Think of tool definitions that never change, then context refreshed once a day, then a conversation that changes every turn.

Each boundary you want cached needs an explicit `cache_control` marker on the block that ends that layer. Keep the stable layers physically first; the render order is `tools`, then `system`, then `messages`. A request allows 4 breakpoints, and the automatic one takes a slot if you also use it.